A hotel chain's concierge agent remembers returning guests' pillow and breakfast preferences. The prototype ran on the Claude API, and now Priya is moving it to Amazon Bedrock. She is about to copy over her request settings unchanged, including the line that opts in to the remembering feature.

That line has to change. The agent's recall comes from memory stores, the beta Claude Managed Agents feature that carries information across sessions, and Bedrock uses a different beta header for them. On Amazon Bedrock, memory store requests send `managed-agents-2026-04-01`. Priya should remove `agent-memory-2026-07-22`, which is the header her prototype used on the Claude API and which should not be sent on Bedrock.

The `agent-memory-2026-07-22` header remains the right one for memory store calls on the Claude API, Claude Platform on AWS, and Claude Models on Google Cloud (Anthropic managed).